`client.beta.sessions.events.stream` in the Python SDK opens the event stream of a Claude Managed Agents session (beta) as a context manager. The `send` call goes inside the `with` block, so the stream is already open. The loop prints text blocks from `agent.message` events and exits on `session.status_idle` or `session.error`.

```python
with client.beta.sessions.events.stream(session.id) as stream:
    client.beta.sessions.events.send(
        session.id,
        events=[
            {
                "type": "user.message",
                "content": [{"type": "text", "text": "Summarize the repo README"}],
            },
        ],
    )

    for event in stream:
        match event.type:
            case "agent.message":
                for block in event.content:
                    if block.type == "text":
                        print(block.text, end="")
            case "session.status_idle" | "session.error":
                break
```